**Comparison: what SDK tracing contributes with and without Claude API spans**

OpenTelemetry spans on Claude Platform have two emitters: the Anthropic SDK inside the application, and the Claude API. Either can be set up alone, and setting up both shows a request's SDK and API spans in one trace.

**Structure in a Managed Agents session.** The SDK emits the `CLIENT` span of each request. When the SDK's session tool runner starts, it lists and streams the session's events, which appear as `anthropic.sessions.events.list` and `anthropic.sessions.events.stream`. In the example chat trace, the first is short and early, and the second stays open almost to the end.

The SDK also marks the run of a custom tool, with a span such as `anthropic.custom_tool_use list_issues` that can hold spans from application code. The API's spans frame that run. One `anthropic.session.turn` ends with the stop reason `requires_action` when the model asks for the tool. Another begins once the runner has sent the result by calling `sessions.events.send`.

**Tokens.** The same request's usage can be on several spans, so the span to count depends on what exists.

| Situation | Sum `gen_ai.usage.input_tokens` and `gen_ai.usage.output_tokens` on |
| --- | --- |
| API spans exist | `anthropic.model_request`, `anthropic.compaction`, `anthropic.session.outcome_evaluation` |
| A Messages API request has no API spans | The SDK's `anthropic.messages.create` span with the kind `CLIENT` |

The second row has one addition. When the API compacts the request's context, take `anthropic.usage.compaction.input_tokens` and `anthropic.usage.compaction.output_tokens` from the same client span and add them too. Once a request has API spans, its client span stays out of the sum.